When a screenshot returned to Claude contains what looks like a planted command, the model can be steered to verify that you actually issued the instruction before carrying it out. You don't have to switch on the scan behind this, since it runs automatically on the output of the computer use tool. The mechanism is Anthropic's set of classifiers for flagging potential prompt injections.